Pulling member costs and then raising a cap means calling two APIs, and each one checks its own permission. A Claude Enterprise team planning such automation should list every API the job will call and hand that list to the primary owner, who picks the scopes while creating the Enterprise Admin API key. Spend limit scopes alone do not cover the cost lookup: the Usage and Cost Analytics API cost endpoint also needs `read:analytics`. A second key is not required, since a single key can hold the scopes for both APIs.